A developer building a genealogy research assistant wants it to remember what a user said three messages ago about a great-grandmother's village. Her first plan is to store every exchange herself and paste the transcript into each new request.

Claude Managed Agents, which is in beta, has a resource for this: the session. A session is an agent instance within an environment, and it maintains conversation history across multiple interactions. It references two resources that are created separately, an agent and an environment. She creates those first, then passes their IDs with the Python SDK:

```python
session = client.beta.sessions.create(
    agent=agent.id,
    environment_id=environment.id,
)
```

Here `agent` and `environment` are the objects she created earlier. Follow-up questions sent to this same session join its history, so the village mentioned earlier remains part of the conversation.